**Quick-reference card: middleware in the Anthropic Python SDK**

Middleware is a function that the Anthropic SDK runs around each HTTP request. Its parameters are the outgoing request and `call_next`, the next handler in the chain.

**Synchronous form**

```python
from typing import Any

from anthropic import Anthropic, APIRequest, APIResponse, CallNext


def logging_middleware(request: APIRequest, call_next: CallNext) -> APIResponse[Any]:
    print(f"-> {request.method} {request.url}")
    response = call_next(request)
    print(f"<- {response.status_code}")
    return response
```

It prints the method and URL before forwarding, then the status code afterward.

**Async form.** Only async middleware is accepted by `AsyncAnthropic`. Convert the function as follows:

| Synchronous | Async |
|---|---|
| `def` | `async def` |
| `call_next(request)` | `await call_next(request)` |
| `CallNext` | `AsyncCallNext` |
| `APIResponse` | `AsyncAPIResponse` |

**Passing several middleware.** The shape depends on the scope:

| Scope | Form |
|---|---|
| Whole client, at creation | `Anthropic(middleware=[first, second])`, a list |
| One request | `client.with_middleware(first, second)`, one argument each |

**One request with an extra middleware.** Here `timing_middleware` is a second function with the same signature as the logger, written to measure duration.

```python
client = Anthropic(middleware=[logging_middleware])

message = client.with_middleware(timing_middleware).messages.create(
    model="claude-opus-5-6",
    max_tokens=1024,
    messages=[{"role": "user", "content": "Hello, Claude"}],
)
```

The call to `claude-opus-5-6` passes through the logger and the timer. Any other request sent on `client` passes through the logger alone.

**Warning.** What `with_middleware()` returns is a copy of the client that uses the same HTTP client as the original. Never close the copy.